**My UI has room for about three sentences. Which effort level makes Claude Opus 5 write that little?**

Effort is the wrong tool for this. On Claude Opus 5, `output_config.effort` controls thinking volume, not visible response length, and changing it does not reliably shorten responses. Ask for the length in your prompt instead, and choose effort separately based on quality and cost. In Python:

```python
client = anthropic.Anthropic()

response = client.messages.create(
    model="claude-opus-5",
    max_tokens=4096,
    messages=[
        {
            "role": "user",
            "content": "In three sentences or fewer, explain what a database index does.",
        }
    ],
    output_config={"effort": "medium"},
)
```

Here the prompt sets the length, while `medium` effort sets how much Claude Opus 5 thinks.